**Q: My manager wants a report on which plugins people really use in our Claude Enterprise org. I listed everything with the Plugins API, but I can't find usage counts, and Anthropic's own plugins are missing. What am I doing wrong?**

You're asking the wrong API. The Plugins API handles inventory and management, such as uploading versions and controlling access. Usage reporting, meaning which plugins and skills your members use and how often, belongs to the Analytics APIs.

The missing entries are expected too. Plugins published by Anthropic are left out of the Plugins API inventory, so `GET /v1/organizations/plugins` won't return them. Their usage is still reported, and you'll find it through the Analytics APIs.